Suppose a Claude API request's last cache hit is at token 6,000, its last 1-hour `cache_control` block is at 9,000, and its final block, a 5-minute one, is at 10,000. The charge is 6,000 cache read tokens, 3,000 1-hour write tokens and 1,000 5-minute write tokens. Both later breakpoints lie beyond the last hit, so both must be misses. Labeling the three positions `A`, `B` and `C`, this is prompt caching's mixed-TTL formula: `A`, `(B - A)` and `(C - B)`.